**Q: If a search result is missing an expiration date or fee status, I assume the ip-legal fto-triage skill just estimates it so the memo looks complete?**

It is told not to. The freedom-to-operate triage skill in Anthropic's claude-for-legal repository has a rule headed "Do not supplement silently." Claude is to attribute each patent to its origin: the search that surfaced it, or the user who mentioned it. The skill forbids inventing a patent number, filling in a claim element that the file doesn't support, or imagining an expiration date. When maintenance fee status isn't available, Claude is to write: "maintenance fee status not verified from search result — confirm in PAIR before relying on in-force status." PAIR is a USPTO system that the skill also names for checking expiration dates.